**Frontmatter hooks in project subagents and workspace trust**

Frontmatter hooks in a project subagent are Claude Code hooks declared in the subagent's frontmatter rather than in a settings file. For workspace trust, which is Claude Code's check on whether a folder is trusted before hooks run, they follow a stricter rule than settings-file hooks do. The settings-file rule, under which non-interactive sessions treat the folder as trusted, therefore does not describe them.